**Reviewing flagged messages by hand from a laptop**

An admin of a Claude Console organization who wants to inspect a Safety Case's flagged messages personally can get a token by signing in with the CLI. Plan for the side effect first: the sign-in switches the active profile for all clients on the machine, and the new token is limited to flagged message reads, so other work that picks it up will fail. On Claude Platform, where the Safety Cases API is in beta, the command is:

```bash
ant auth login --profile flagged-messages --scope flagged_messages:read
```